Two copies of the same crop-rotation plan differed, and a farm-management developer wanted to know why. The app had saved the file the instant the last allowed review ended, yet a later download contained further edits.

That fits how Claude Managed Agents (beta) ends an outcome that uses up its rounds. An outcome is a task plus rubric sent as `user.define_outcome`, and its optional `max_iterations` defaults to 3, with a maximum of 20. When a `span.outcome_evaluation_end` event has `result: "max_iterations_reached"`, no further grader cycles run. The agent may run one final revision, and then the session goes `idle`.

The app should therefore wait for `idle` before fetching the plan, since the file can still change after this event. It should also not wait for another grade, because any final revision goes unscored. Marking the plan for an agronomist to read is a reasonable next step.